`reference/artifact-example.html`, in the `shared` directory of Anthropic's small-business plugin, is a complete working page that uses every component of the house artifact style, provided for copying structure directly. It is a standalone file with a full doctype/head/body skeleton so that it opens in a browser. That brings one caveat. When the publishing surface wraps content in its own document skeleton, as the Artifact tool does, only the styles and the body content are copied, never the doctype, html, head or body tags.